A developer of a library catalog chatbot keeps every tool in two places: the Python function and a JSON description of its arguments. Last week a parameter was renamed in one and forgotten in the other.

The Anthropic Python SDK offers the `@beta_tool` decorator for this. It makes a plain function into a runnable tool for the tool runner, the beta helper at `client.beta.messages.tool_runner()` that drives the tool-calling loop. The input schema, which tells Claude what arguments to pass, is derived from the function's signature, so there is no `input_schema` JSON to write or keep in step.

```python
import json
from anthropic import beta_tool

@beta_tool
def search_catalog(author: str) -> str:
    """Find books by an author.

    Args:
        author: Author's full name.
    """
    return json.dumps({"titles": ["Example Title"]})
```

The decorated `search_catalog` goes directly into the runner's `tools` list.